After buying AI licenses for his developers, a CTO sees little change and suspects he picked the wrong product. Drew Garner, Smartsheet's SVP of AI & Data Platform, argued that most companies misread this: "they think it's a tools problem. It's not. It's a knowledge problem." Smartsheet's engineers had faced their own version before adopting Claude Code. Their AI coding tools stopped at line-level code completion, and data sat fragmented across Snowflake, service databases and internal APIs. Garner's prescription has two steps. A team first changes its culture "to be OK with letting the tool write code for you." It then goes further by teaching the tool the team's patterns, so that it improves at the team and organization level and not just for individuals.